Shared and delegated mailboxes are not supported by Claude for Outlook. When an Enterprise plan organization uses sensitivity label blocking for one or more Microsoft Purview labels, email in such a mailbox displays a label-check error. Some older Outlook versions display the same error on all drafts, which an Outlook update or a switch to Outlook on the web resolves. In both situations the text on screen is "Can't check this email's label".